`stream.Next()`, `stream.Current()` and `stream.Err()` are the three methods used to read a Claude Managed Agents session event stream in the Anthropic Go SDK. `Next` serves as the loop condition, `Current` returns the event for that iteration, and `Err` is checked once the loop is over to catch stream errors. The stream itself comes from `client.Beta.Sessions.Events.StreamEvents`.

```go
for stream.Next() {
    current := stream.Current()
    fmt.Println(current.ID)
}
if err := stream.Err(); err != nil {
    panic(err)
}
```